A successful test is not proof that a Claude API call can stay in a Claude Managed Agents (beta) cloud sandbox with `limited` networking. The call may be restricted, with its error not yet applying to that sandbox, in which case it still has to be moved outside. This gap exists because some errors from the limited-sandbox restrictions arrive at sandboxes in stages.